**Q: So many generated apps look alike. Did the Canopy spec in Anthropic's re:Invent demo say anything about avoiding that?**

It did, explicitly. The aesthetic guidelines of the Canopy build plan, in the archived riv2025-long-horizon-coding-agent-demo repository, aim for a distinctive look that is professional and functional but avoids "the typical AI-generated purple gradients, excessive rounded corners everywhere, and generic "modern" aesthetic." To get there, the plan combines a forest canopy palette of deep greens, warm earth tones and amber accents with JIRA-inspired information density and better whitespace. It adds subtle organic touches: rounded corners, soft shadows and natural color transitions. Headers use Space Grotesk and body text uses DM Sans.